An elevator-maintenance firm turns technicians' rough notes into tidy reports with Claude on Amazon Bedrock. Its Ruby code was set up for the `InvokeModel` API, and the team now wants the `bedrock-mantle` endpoint. A developer assumes the same class and gems will carry over.

The Anthropic Ruby SDK has one client per Bedrock endpoint, and each requires its own AWS gem:

- For the `InvokeModel` API on the `bedrock-runtime` endpoint, the class is `Anthropic::BedrockClient` and the gem is `aws-sdk-bedrockruntime`.
- For the `bedrock-mantle` endpoint, the class is `Anthropic::BedrockMantleClient` and the gem is `aws-sdk-core`.

The move therefore touches the class name and the required dependency. The report writer swaps `Anthropic::BedrockClient` for `Anthropic::BedrockMantleClient` and makes sure `aws-sdk-core` is available. Any code that stays on `InvokeModel` keeps `Anthropic::BedrockClient` and `aws-sdk-bedrockruntime`.